**A host that may not have reverted yet**

Imagine abandoning a new certificate authority (CA) on a Claude Enterprise MCP tunnel while an added host's proxy possibly still presents a certificate from it. Revoking that CA would make requests fail immediately wherever it's still used. One remedy is finishing the move back to the old CA on every host before going further. For research preview tunnels, release 3.0.0 is the earliest covered. The other remedy puts the new CA's fingerprint on the list of CAs in use.